**Handling `/clear` in a TypeScript Agent SDK app**

Sending `/clear`, or one of its aliases, swaps out the conversation while the Claude Agent SDK session keeps running. The app learns of this through a message with `type: "conversation_reset"`, and within a `query()` call nothing else causes that message. Two steps follow: start an empty transcript keyed by `new_conversation_id`, and drop the cached session title. The SDK calls this message `SDKConversationResetMessage`.

```typescript
if (message.type === "conversation_reset") {
  transcripts.set(message.new_conversation_id, []); // your own transcript map
  cachedTitle = undefined;
}
```